To tell which button a user clicked in a Zoom message card, a webhook handler relies on the button's `value`. That works because the app gave each entry in the card's `actions.items[]` its own distinct `value` when it sent the card. After the click, Zoom delivers `interactive_message_actions` to the webhook, and the handler branches on the `value`. Sending the card, receiving the webhook and routing on `value` together make up the button-action pattern for the Zoom Chatbot API, documented in the team-chat skill of the Zoom plugin in anthropics/knowledge-work-plugins.